**What would "listed under another ID" look like in practice on Amazon Bedrock? I'm debugging a newer model on self-hosted Claude Managed Agents and want something concrete to compare.**

Compare your configured `model_id_prefix` with the IDs of the model's Amazon Bedrock inference profiles. If the model has no inference profile whose ID starts with that prefix, you have an example of Bedrock listing the model under another ID. A server with `inference.provider` set to `bedrock` may then fail to find the model, and saving an agent that names it returns `model is not supported`.

Map the model ID and restart your servers. If a profile does match your prefix, check the other known cause, an unreadable model list, by reviewing the list permissions and `inference.list_models`.